**How do I list who's in a Zoom Video SDK for Web session, and how do I end the session instead of just leaving?**

Both jobs are handled on the client object itself. `client.getAllUser()` returns the participants, and `client.getCurrentUserInfo()` returns the entry for the current user. Leaving and ending use the same method with a different argument:

```javascript
client.leave()      // leave the session
client.leave(true)  // end the session
```

Called with no argument, `leave()` takes you out of the session. Passing `true` ends the session.